A data analyst at a high-volume plant finds that the vendor's API works, but it permits too few calls to pull all the production records she needs. She wonders whether the API has to be abandoned. The custom-connector skill in Anthropic's Claude for Manufacturing plugin says it does not. When rate limits are too low for the data volume, the skill tells Claude to move the bulk path to Tier 7 of its seven-tier access ladder, which is a scheduled export, and to keep the API for events. In the skill's words, "The two tiers coexist." The analyst would therefore end up with an export specification covering the large volume of records, while the API connection continues to carry event data.